**Q: I thought archiving froze a memory store completely. Are the notes in it locked away for good, or can I still pull them out and clean up?**

Archiving doesn't lock you out. For an archived memory store in Claude Managed Agents (public beta, header `agent-memory-2026-07-22`), the API still lets you read its memories and delete them. You can also redact past memory versions, the immutable snapshots produced by each change to a memory, and you can delete the store itself.

What archiving blocks is adding and changing: memories can't be created or updated, the store can't be updated, and it can't be attached to new sessions. There is no unarchive, so those limits are permanent.